**One workspace per minted token**

An OAuth access token obtained by exchanging an external OIDC identity with Anthropic covers exactly one workspace, and that workspace must be one where the governing rule is enabled. Where several workspaces qualify, the choice falls to the caller at the moment of exchange. The object that checks the match conditions and mints this token for the resolved target is the federation rule, which the Anthropic Terraform provider exposes as `anthropic_federation_rule`.